A backend engineer at a small consultancy generated a signed token for joining Zoom meetings and is about to paste it into the project's settings file next to the app credentials, planning to reuse it for months. The Meeting SDK reference in the Zoom plugin, part of Anthropic's knowledge-work-plugins repository, advises a different approach. It classes `MEETING_SDK_JWT`, the generated Meeting SDK signature, as a runtime-only value, separate from the six standard `.env` keys.

Two rules apply: "Generate server-side and keep short-lived." Signing uses `ZOOM_SDK_SECRET`, the signature generation secret, which the reference says must never be exposed in frontend or mobile clients. The engineer leaves the token out of the file and has the server create a short-lived `MEETING_SDK_JWT` at runtime.